**Conversation search without an index**

Conversation search in Claude Desktop on third-party (3P) works by scanning the per-session files on the device at the moment a search is made. That holds whether Claude or the user runs the search. No index of conversation content exists, either on a server or locally, and the files of each conversation remain in a directory of their own.